**Q: I finished a little app that runs on Claude and I'm pretty proud of it! I was looking around the Claude Cookbooks repo for somewhere to show it off. Where do people do that?**

Two communities are recommended for this. The issue guidelines of the Claude Cookbooks repository (anthropics/claude-cookbooks, in `.github/ISSUE_GUIDELINES.md`) say the best places to showcase a project built with Claude are the **#share-your-project** channel on Anthropic's Discord (anthropic.com/discord) and the **r/ClaudeAI** community on Reddit (reddit.com/r/ClaudeAI).

The guidelines describe these communities as great for getting feedback, connecting with other developers and showcasing your work.